The security requirements in the sample REST API prompt of Anthropic's guide "Scaling agentic coding across your organization" are written as concrete numbers and rules. Passwords need at least 8 characters, including uppercase, lowercase, a number and a special character. Logins are rate limited to 5 attempts per 15 minutes per IP. JWT tokens expire after 1 hour and refresh tokens after 7 days. The prompt also asks Claude Code for input sanitization against XSS and SQL injection, CORS configuration for frontend integration, and request logging for security auditing.